The prospect-intake skill of Anthropic's Claude for Financial Advisors plugin forbids Claude from fabricating any figure that isn't legible or present in a prospect's files. Such a figure is marked "— not shown on file provided". One exception applies: if a connected meeting-intelligence tool (Zocks, for example) already captured the fact in a prior conversation with the prospect, Claude uses that fact instead of flagging it missing, and always labels it as coming from that conversation.